Will the sales reps notice anything? A manager at an industrial-valve manufacturer asks before IT swaps the early connection between Claude and the parts catalog for a new one.

They will, because they have to connect again. Replacing a Claude Enterprise MCP tunnel marked "This is a beta tunnel" creates a tunnel with a new domain, and the new domain gives each connector a new URL. The handover has three stages:

1. An Owner adds each new connector that wasn't already added during setup. The old connectors stay in place.
2. Members, here the reps, connect again using the new connectors.
3. Once members have connected, an Owner opens **Organization settings > Connectors** and removes each custom connector that points at the old domain.

The old install is stopped only after those three stages.